**The `Tag: 9n156` dialog from the Claude Office add-in on Outlook for Mac shows a Correlation Id. Should I send it to Anthropic so they can look it up?**

Anthropic's logs won't resolve it. The Correlation Id in that dialog is resolvable in your organization's own Entra sign-in logs, so look it up there, or hand it to an admin who can. The dialog appears when the host's auth broker can't complete. The Entra app guide in the claude-for-msft-365-install plugin names two causes to check. Almost always, a sovereign-cloud account is hitting an app registered in the commercial cloud. If the app is already in the right cloud, the deprecated *Require approved client app* Conditional Access grant may be blocking nested app authentication (NAA).